# How the Claude for Government allowance is measured

Every Claude for Government user with a seat has a seat tier, which is the allowance package that an administrator assigned to them. The tier provides two usage windows that run side by side. The **5-hour window** caps how much a person can use in a short burst, and the **7-day window** caps how much they can use over a full week. Each window refills on its own schedule, and the user takes no action to get the allowance back.

The unit of measurement is work, not messages. Each message draws down the allowance in proportion to the effort needed to answer it. A brief question at the start of a fresh conversation costs very little. A long conversation costs more, and so does a request that produces a large amount of output. Two colleagues who send the same number of messages can therefore use very different shares of their allowance.

Two rules cover messages that end without a complete answer. When the user cancels or closes a response that is still being written, the message counts against the allowance anyway. When a problem on the service side makes a request fail before Claude has begun responding, the allowance that the request would have used is returned automatically.

One full window is enough to stop work. As soon as either the 5-hour or the 7-day window reaches 100%, access to Claude pauses until that particular window resets. During the pause the user can still sign in to the web portal and browse it, but new messages cannot be sent. A dot on the portal's **Usage** tab marks the full limit for as long as it lasts.